**Verifying backend tests without screenshots in the long-horizon coding agent demo**

Backend tests needed a way to be marked as passing without a Playwright screenshot, which a gate in `src/security.py` had demanded of every test. The fix added a second route in that file: a `-result.txt` carrying the sentinel `VERIFIED_BY: backend-verify.cjs` is accepted in place of screenshots. A new script produces such files by running shell commands and writing `-result.txt` and `-console.txt` artifacts, and it lives at `frontend-scaffold-template/backend-verify.cjs`. The work was committed on `kb/improved-harness` and is recorded under issue #22 in the CLAUDE.md of Anthropic's archived riv2025-long-horizon-coding-agent-demo repository.